Mei routed Claude's page fetching through her engineering firm's own MCP server. She now has two open questions: what to do about people whom the change does not reach, and where her rule that asks before visiting a certain domain should go.

Her setup uses `replacesBuiltinTools` in a `managedMcpServers` entry of Claude Desktop on 3P, which makes Claude's web fetch get every page through a tool of that server. To cover the gaps, she also lists `WebFetch` in `disabledBuiltinTools`. That applies to older versions, to Claude Code outside the app, and to groups without this server.

Rules and hooks are written on `WebFetch`. Beside a `domain:` deny or ask rule, the replacement tool must return `destination_url` in its structured content, so Mei has the server's developer add that field to the tool's result.